Greg, a network engineer at a county office, published the text record his Claude for Government tenant administrator handed him. The administrator clicked **Verify now** a moment later and it failed. Greg suspects a typo, and he also asks if he can delete the record afterward to keep the zone tidy.

A failure on the first attempt can simply be timing. DNS changes take a while to propagate, so the administrator should wait briefly and click **Verify now** again on the Identity and access page.

The cleanup idea should be dropped. After a domain is verified, its DNS TXT record should remain published for as long as the agency is using Claude for Government. Greg can label it in his records so that a later tidy-up doesn't remove it.